The Papers with Code plugin for Claude, a tool for searching and reading AI/ML papers through the public Papers with Code catalog, includes two components. The first, Paperswithcode, connects to paperswithcode.co. The second is called pwc-mcp and supplies Papers With Code MCP tools. Both appear under "What's included" on the plugin's listing in the Claude marketplace.